A genealogy site keeps a modest-size copy of each census page alongside a full-resolution scan. It sends the smaller copy to Claude to locate family names, then wants sharp crops from the big scan without a second request.

Relative coordinates handle this. They are fractions in [0, 1], obtained by dividing the pixel coordinates from the Claude API by the dimensions of the resized image Claude processed. Such a fraction can be multiplied by the dimensions of whichever surface the application acts on: the original image, a full-resolution scan, or a screen. In Python:

```python
rel_x, rel_y = x / resized_w, y / resized_h
on_upload = (rel_x * upload_w, rel_y * upload_h)
on_scan = (rel_x * scan_w, rel_y * scan_h)
```

Screens whose screenshot pixels differ from logical coordinates (HiDPI displays) additionally require dividing by the display scale factor.